A nonconformance report (NCR) has to say which requirement a part violated, and a drawing or spec may have been revised since the part was made. The revision to cite is the one the part was actually built to, even when a newer one is now current. A complete citation gives the document, the locator within that document, the characteristic and its stated value. These are the instructions that Claude receives from `ncr-writeup`, the NCR skill in Anthropic's Claude for Manufacturing plugin.